Extending the Sentry triage quickstart for Claude Managed Agents with a memory store or a second vault takes one additional file, for example `memory_stores/<name>.yaml` or `vaults/<name>.yaml`. That file gets added to this line in `setup.sh`:

```
ant apply --yes agents environments vaults
```

Once applied, the resource's ID is recorded in `claude-lock.json`. Code retrieves it the same way `deploy.py` does, with `lockfile_id()`.